An undergraduate preparing for the Putnam keeps running into the same trouble. A proof looks convincing when its author rereads it, and the gap only shows up when someone else goes through it. He wonders whether any AI tool for contest problems deals with this weakness of checking one's own work.

The Math Olympiad plugin in the Claude marketplace is described as addressing exactly that. According to its listing, it solves competition math "with adversarial verification that catches what self-verification misses." Self-verification means the solver reviewing its own argument. The listing explains the alternative in one line: "Fresh-context verifiers attack proofs with specific failure patterns." So the checking is done by verifiers that start from a fresh context, and they try to break the proof by looking for particular kinds of failure.